**Q: I'm about to add a GitHub Actions workflow to claude-agent-sdk-python, and one of its jobs will call Claude. Are there security rules I have to follow?**

There are. Workflow jobs in the anthropics/claude-agent-sdk-python repository that call Claude run with three protections, and the repository's CLAUDE.md says to keep them whenever you add or edit a workflow:

1. An egress-firewall runner: the job has `runs-on: ubuntu-24.04-firewall`, a GitHub-hosted runner that filters outbound network traffic.
2. A network allow list: `.github/egress-firewall.yaml` lists the hosts those jobs may reach, besides any that GitHub's firewall allows by default.
3. Auto permission mode: every step that runs the Claude Code action passes `--permission-mode auto` in `claude_args`.

The instruction covers changes to existing workflows as well as new ones.